Three weeks ago, Ravi had Claude make an onboarding presentation, and now he is scrolling through old conversations to find it. He wants a file for his manager, a second version for contractors, and to clear out some abandoned drafts.

In Claude Desktop on third-party (3P), everything he made with Design and Slides sits in one place: all of a user's designs and decks are listed under **Artifacts** in the sidebar. From that list, Ravi handles each job:

* **Get a file**: he opens the deck and clicks **Export**.
* **Make a copy**: he opens the deck, clicks its name, and clicks **Duplicate**.
* **Remove a draft**: he right-clicks it in the list and clicks **Delete**.

The same steps work for designs, such as wireframes.